**Do you need to grant Claude Code extra access?**

The answer depends on where the session begins and where the work lives. If the code is one large tree and you launch Claude Code from its repository root, every file is already within reach and there is nothing to configure. If you launch from a subdirectory, or the task touches a second repository checked out elsewhere, Claude needs access to directories beyond its starting point. Both cases use the same tools: `additionalDirectories` in settings, or `--add-dir` at launch.